`shared.exit_ticket` stores the closing task of a social studies lesson in the `lesson.json` written under Anthropic's `k12-lesson-plan-creation` skill (repository anthropics/k12-teacher-skills). Its shape is:

```
{student: <exit-ticket prompt>, teacher?: <collection note>}
```

The three sort entries, which use standard labels and explicit criteria, are a separate `cards` block. That block is placed in the lesson plan after the exit ticket has been pulled in, as shown in `example_lesson.json`.